A function and a struct are what a Go client needs to reach the Claude API with a SPIFFE identity. The function, typed `func(ctx context.Context) (string, error)`, returns the JWT-SVID, the workload's signed token. The struct names the federation rule, organization, service account and workspace:

```go
opts := option.FederationOptions{
	FederationRuleID: os.Getenv("ANTHROPIC_FEDERATION_RULE_ID"),
	OrganizationID:   os.Getenv("ANTHROPIC_ORGANIZATION_ID"),
	ServiceAccountID: os.Getenv("ANTHROPIC_SERVICE_ACCOUNT_ID"),
	WorkspaceID:      os.Getenv("ANTHROPIC_WORKSPACE_ID"),
}
// fetchJWTSVID has type func(ctx context.Context) (string, error)
client := anthropic.NewClient(option.WithFederationTokenProvider(fetchJWTSVID, opts))
```

In `github.com/anthropics/anthropic-sdk-go/v2`, both are combined by `option.WithFederationTokenProvider`.